# Code Review: Should the Workshop's Two Options Builders Be Merged?

**Repository:** anthropics/agent-sdk-workshop, the workshop for the Python Claude Agent SDK (claude-agent-sdk-python).

**Proposed change:** Replace `build_options()` in `01-guided-demo/agent.py` and `_build_options()` in `02-breakouts/_shared/agent_base.py` with one shared function, since both follow the same pattern.

**Review outcome:** Keep both. The duplication is intentional.

**The demo version is meant to be read.** `build_options()` is the workshop's teaching centerpiece. It uses minimal abstraction, keeps every toggle inline and carries comments throughout. A toggle is a boolean switch for one capability, and each block of the function reveals which `ClaudeAgentOptions` field that capability fills in. The stated goal is that an attendee reads it once from top to bottom and leaves knowing the full API surface.

**The breakout version is meant to be used.** `_build_options()` accepts any config module, validates it and translates tool categories into tool names. It lives in `_shared/`, whose runner every breakout uses. All breakouts also have one layout:

```text
config.py
run.py
README.md
data/
```

Because the layout and runner are common, a person who learns one breakout can facilitate any room.

**What a merge would cost.** A unified function would go wrong in one of two ways. Either the teaching version would fill up with generality, or the breakout version would fill up with workshop-specific comments. For a teaching repository, two implementations of one pattern are the chosen trade-off.